# Decision guide: which part of AI Fluency for Scientists addresses your situation?

Claude Academy's AI Fluency for Scientists (beta) is written for working life scientists at the bench, in computational roles or in clinical work, with no AI background assumed. Its sections answer different needs.

**You have not yet handed any work to an AI.** "Lay the groundwork" covers this stage. Its advice is to make a plan first: decide how you will collaborate with the AI and which data you feel comfortable sharing. You finish with an understanding of different approaches to collaboration and your own rules for what to share.

**The answers you get feel generic.** Look to "Give AI the context and goals it needs." The course teaches that AIs tend toward generic answers when they lack context about your work, and it shows how to make that context persist between sessions. The result is an AI that already knows your research, methods and goals, plus five experiments to try with it.

**The AI only helps while you sit with it.** "Learn to work agentically" explains why: in a chat you direct every step, so time is saved only while you are present. You learn to hand over a whole workflow and judge whether to trust the output, ending with a tested skill that does part of your work your way and an agent that reports on your field weekly.

**A new model has come out and you cannot tell whether it matters.** "Set benchmarks for the progress that matters to you" holds that public scores say little about your own tasks. You build a repeatable benchmark that gives an answer in minutes, and you decide ahead of time what you will do when a model proves better.